**My tools have fairly cryptic names. Claude's tool search only looks at the name, right? Do I need to rename everything?**

No, the name is just one of four fields that get searched. The Claude API's tool search tool, which finds tools in your catalog so Claude can load them on demand, covers tool names, tool descriptions, argument names and argument descriptions.

That scope is the same for the regex variant (`tool_search_tool_regex_20251119`) and the BM25 variant (`tool_search_tool_bm25_20251119`), both available on Claude 4.5 and later models. A tool with an opaque name can therefore still be matched through words in its `description`, or through an argument such as `location` in its `input_schema` and that argument's description.